**Q: I figured `/rewind` in Claude Code only skips files when they're symlinks. I have none, but it still skipped one. What else triggers this?**

Links are only one cause. A `/rewind` code restore skips a tracked path in any of these situations:

- The path is, or became, a link or other non-regular file.
- Its directory changed since the checkpoint.
- It is on another computer and the session was resumed.
- It is behind a link in a folder that sandboxed commands can write.
- Its backup could not be safely read.
- A file could not be backed up, in which case files created since may be kept too.

Claude Code then shows `Restored the code, but skipped N files` and leaves the skipped files untouched.